Standing up a ledger reconciliation agent from Anthropic's anthropics/financial-services repository requires an Anthropic API key and the addresses of two read-only MCP connectors, one for the general ledger and one for the subledger. These go into `ANTHROPIC_API_KEY`, `GL_MCP_URL` and `SUBLEDGER_MCP_URL` respectively.

```bash
export ANTHROPIC_API_KEY=sk-ant-...
export GL_MCP_URL=...           # read-only GL MCP
export SUBLEDGER_MCP_URL=...    # read-only subledger MCP
../../scripts/deploy-managed-agent.sh gl-reconciler
```

The last line, run from inside `managed-agent-cookbooks/gl-reconciler`, deploys the GL Reconciler managed-agent template.